**Q: Inherited an MCP tunnel in our Claude Enterprise org, and its page says "Beta token". Can I just point a fresh Docker Compose stack at it?**

Hold off, because that label marks a research preview tunnel. A tunnel's page in claude.ai identifies one in any of three ways: it shows a **Beta** badge, it shows **Beta token**, or it has no **Connect tokens** section. One sign is enough.

Read the "Upgrading from research preview" guidance before starting the Docker Compose setup. The standard setup has an Owner click **Create connect token** under **Connect tokens** to make the token that the tunnel client connects with, and a research preview tunnel's page may not have that area.